One mileage figure in a delivery fleet's monthly report matches nothing in the vehicle database. The report came from an agent that reads each van's odometer through a tool, works through sixty vans, and writes the totals at the end. To keep the conversation small, older tool output is removed along the way.

That removal is context editing with the `clear_tool_uses_20250919` strategy, which clears old tool results. Claude Sonnet 5.5 and Claude Sonnet 5.6 can both make up values that have been cleared, so staying on either model leaves the risk in place. Claude Sonnet 5.6 also gets no warning before the clearing, unlike Claude 5.5 and earlier models, and might fetch the readings again.

The developer needs to verify that the agent keeps the tool results it depends on. Comparing the final report's numbers against the database on a full-length run shows whether any were invented.